A mobile studio has an agent that reads crash reports and proposes fixes. One engineer wants to adopt the newer version of their Claude model immediately; another points at the price list and wants to stay. Both are arguing from the price per token.

On the Claude Platform, the basis for comparing models is cost per completed task:

```text
cost per completed task = total spend / crashes fixed
```

In Anthropic's coding tests, most upgrades to a newer version cost less per solved task. That finding is internal and directional, and a newer model can raise cost per task as well as lower it.

The team settles the question with a test before switching. They run the same set of past crashes through the current model and the newer one, record the spend and the number fixed, and compare the two ratios.